`client.beta.agents.*`, `client.beta.environments.*`, `client.beta.sessions.*`, `client.beta.vaults.*`, `client.beta.deployments.*` and `client.beta.deployment_runs.*` are Anthropic SDK namespaces for Claude Managed Agents (beta). Every call made through them gets the beta header `managed-agents-2026-04-01` automatically. Two neighboring namespaces behave differently: `client.beta.memory_stores.*` gets `agent-memory-2026-07-22` instead, and `client.beta.files` does not add `managed-agents-2026-04-01`, so a file listing filtered by `scope_id` must pass it explicitly.